**Q: I've written proposals for years and I assume "capacity" in the grant-rfp-writer organization profile just means budget and headcount. Correct?**

Those are only the first two items. The grant-rfp-writer skill in Anthropic's Small Business plugin does record annual budget or revenue and staff count under capacity, but the list continues. It also holds the service area, bonding capacity, and insurance limits and carriers. On the financial side, it records audit status with the most recent audit date, and the indirect cost rate along with whether that rate is federally negotiated. One item is conditional: accounting system adequacy is included where a funder tests it.